### Triage on a noisy server without feeding Claude every line

*On-call engineer here. I want Claude to tell me what's failing on a server, but almost all the log lines are routine. Any pattern for this?*

Data filtering with programmatic tool calling fits. On the Claude API, with the code execution tool at `code_execution_20260120` or later and a supported model such as `claude-opus-5-6`, Claude can write Python that calls your log tool and trims the text before it reaches the context window:

```python
server_id = "srv-01"
log_text = await fetch_logs({"server_id": server_id})
errors = [line for line in log_text.splitlines() if "ERROR" in line]
print(f"Found {len(errors)} errors")
for error in errors[-10:]:
    print(error)
```

The list comprehension retains lines containing `ERROR`. The script prints just two things: how many errors matched, and the final 10 of them via `errors[-10:]`.